**Reference: what a round leaves in `vN/`**

Each round of eval hill-climbing (`/claude-api hillclimb`, the loop that edits a Claude-powered app and re-scores it on a fixed eval) has its own directory, `vN/`, where N is the round number.

| Path | Contents |
|---|---|
| `vN/change.patch` | The diff of the edit made to the actual codebase files |
| `vN/skill.md` (for example) | The complete artifact after the change |
| `vN/results.jsonl` | Per-case results |
| `vN/summary.json` | The aggregate |
| `vN/traces/<id>_rep<k>.json` | A transcript for every case |

The patch documents what changed and lets the round be reverted cleanly. An artifact that did not exist before is diffed against `/dev/null`. The snapshot answers a different need: whether the loop is tuning a system prompt, a skill file or something else, a reader can open any round and see the whole thing without replaying earlier patches.

The traces directory holds test-split transcripts as well as train-split ones. Held-out cases are protected at hand-off, where the analysis that proposes the next change is given only train files. The report and the closing before/after pairs depend on test traces being on disk.

Two other files matter. The runner does not produce `trajectory/scores.tsv`; the report builder, full or lite, regenerates it from the results, summary and traces. And `errors.jsonl` tracks the round's infrastructure health: retries, timeouts and served-model mismatches. If that profile departs grossly from the baseline's, the round's score is not comparable, so the round is voided and run again.